**Existing rate limits that a workflow run draws on**

Organization rate limits already in place absorb the work of a Claude Managed Agents workflow run (beta), an execution of an agent-written program. Model requests from the run's threads count toward the Messages API rate limits of whichever model each thread uses, together with other traffic, so leave room or request higher limits. Client requests that retrieve or list the session, its threads and their events count toward the read limit for Managed Agents endpoints, so follow the session's event stream rather than polling.